A utilization review coordinator has an imaging request for a member in a particular state and needs to find which Medicare coverage rules apply to that service there.

The prior-auth skill in Anthropic's anthropics/healthcare repository does this lookup with the CMS Coverage MCP Connector, a tool server for coverage policy search and retrieval. It offers `cms_search_all(...)` and `cms_lcd_details(...)`, used to find applicable LCDs/NCDs (the Medicare coverage policies the skill draws on), retrieve detailed coverage criteria and check covered codes.

During intake, the skill tells Claude to search with the service description and the member's state, capped at ten results:

```python
cms_search_all(
    search_term="[service description]",
    state="[member_state]",
    max_results=10
)
```

On success Claude is to display the policy ID and title it found, along with a notice that payer-specific policies may differ for commercial or Medicare Advantage plans.